Consider a weekly tracker, built on the Claude Agent SDK, that lists which TODO items from the previous week remain open. Its comparison depends on the finding ids in the last reply and on nothing else the agent read. Such a job gains a new judgment of the code every cycle and avoids relying on a stored session that might have aged or disappeared. In the Claude Cookbook's scheduled reviewer recipe, the matching choice is a fresh session with the prior findings fed in.